A media streaming company's setup script adds a credential for Claude in Slack, receives `503`, retries, and gets `credential_already_exists`. The script logs a failure, although the credential is there.

In the Claude Tag API, a beta for Claude Enterprise organizations only, a `503` response leaves open whether the change was stored. When the first request to add a credential to a Claude Tag Bundle did go through, the resend answers `credential_already_exists`. Adding a domain entry works the same way, with `domain_already_exists`. The script's retry logic should expect these codes after a `503`.

Setup requests, which set up a Slack channel, carry similar uncertainty. Their `503` comes with no error code, and the channel might already be set up, so the script shouldn't record it as untouched.